Returning to a half-finished planning session after a long weekend, users of a garden design app get an error in place of Claude's answer. The app had uploaded their yard photos with a short lifetime and still sends the same references.

This is how expiration works in the Claude Files API. A file uploaded with the `expires_in_seconds` form field gets an `expires_at` timestamp. Once that moment arrives, a Messages request that references the file fails before inference, so the model never produces a reply. Downloading the content of an expired file with `GET /v1/files/{file_id}/content` returns a 404 error.

The app can check first, since metadata stays readable for up to 30 days after expiry. With the Python SDK:

```python
file = client.files.retrieve_metadata(file_id)
print(file)
```

If `expires_at` is in the past, the app uploads the photo again and uses the new `file_id`. The old file's expiration cannot be changed.